**Q: I need to fill in PDF forms programmatically and I've heard pdf-lib is good at keeping the form intact. Does Anthropic's research agent demo back that up?**

It does. The pdf skill reference at `research-agent/.claude/skills/pdf/REFERENCE.md` in anthropics/claude-agent-sdk-demos says, in its tips for form filling, that pdf-lib maintains form structure better than most alternatives. The claim is comparative and covers most alternatives rather than all of them. pdf-lib is the MIT-licensed JavaScript library for creating and modifying PDF documents. The reference gives a second tip for this job as well: pre-validate the form fields before processing.